**My parser crashed because a Claude Sonnet 5 response had no thinking block. I asked for `"summarized"`, so shouldn't one always be there?**

No. `thinking.display` sets which text thinking blocks hold. It doesn't make Claude think or guarantee that a block exists. When Claude skips thinking for a request, the Messages API response has no thinking block, whether the value is `"summarized"`, `"omitted"`, `"updates"`, or `"titles"`.

```json
{"thinking": {"type": "adaptive", "display": "summarized"}}
```

With adaptive thinking, as in this request, Claude Sonnet 5 determines whether and how much to think, so it can skip thinking. Treat the block as optional in your parser. A missing block also differs from an empty one, which is what `"omitted"` produces. For more frequent thinking, raise `output_config.effort`, then steer thinking from the prompt.